Long answers worry a graduate student in topology: he fears that a model reasoning through his lemma will hit the length cap halfway and lose everything it worked out. The `/math-proof:solo` skill in Anthropic's math-proof plugin for Claude Code is designed around that risk. With `solo`, Claude works the problem itself, in his own session, as one long turn. The skill instructs it to write its plan and each intermediate result to a notes file before reasoning further, so that a response cut off at the output limit loses nothing already written. He starts it by typing the command followed by his problem:

```
/math-proof:solo <the complete problem statement, or the path of a file holding it>
```

Of the plugin's two skills, `solo` is the lighter one, and the plugin's README advises trying it first, before the multi-agent `/math-proof:siege`.